`The block is bound to a different conversation` is text found in a Claude API error about a thinking block, the content block that carries Claude's reasoning. One cause involves an async tool call that was still running during compaction at a token threshold and that the application later edited or removed. Leave that call and its latest result untouched in `messages` (named `Messages` in C# and Go), and send later results in new blocks.